**An odd bracketed line in a reopened session**

A technical writer reopens last week's Claude Code session to finish a set of API examples. Scrolling back, she finds a line she doesn't remember and worries that the session is damaged:

```text
[Unsupported tool content removed]
```

The line is a placeholder that Claude Code writes on purpose. When Claude Code connects directly to the Anthropic API and loads or previews a saved session, it strips out tool content that the Anthropic API doesn't accept. Where the removed content sat between two thinking blocks, it leaves this line in its place.

She doesn't need to do anything, because the session continues without the removed content. The removal happens only on a direct connection to the Anthropic API, and Claude Code versions before v2.1.246 don't perform it.